Last write wins: that is the rule for an agent update in Claude Managed Agents (beta) when the request carries no version number. Such an update is unconditional, so when two of them target the same agent, neither is checked against an expected version and the later one prevails. This behavior comes from omitting the optional `version` field in UpdateAgent (`POST /v1/agents/{agent_id}`). A caller that wants a mismatch reported as a 409 has to send the field.